**Following the error text too literally in a renovation estimator**

A home renovation estimator needs Claude's strongest setting for whole-house quotes and a lighter one for follow-up questions. With thinking turned off, on a Claude model that limits effort in that state, the Claude API returned this 400 `invalid_request_error`:

```text
output_config.effort 'xhigh' is not supported when thinking is disabled on this model. Use effort 'high' or below, or enable thinking.
```

The developer read "enable thinking" as `thinking: {"type": "enabled"}`, and that request was rejected too, because these models don't accept `"enabled"`. What they need is adaptive thinking, which he gets by omitting the `thinking` field (`Thinking` in C# and Go) or by stating it:

```json
{
  "thinking": {"type": "adaptive"},
  "output_config": {"effort": "xhigh"}
}
```

The same change lets him use `max` or vary effort between turns.